**The template analysis phase of lbo-model**

The template analysis phase is the examination that Anthropic's lbo-model skill (model-builder agent plugin, anthropics/financial-services repository) has Claude carry out on a leveraged buyout template before filling formulas. It has six steps:

1. Map the structure and note which sections feed into others.
2. Understand the timeline: which columns are which periods, whether a "Closing" or "Pro Forma" column exists, and where projections start.
3. Identify input cells versus formula cells.
4. Read row labels carefully rather than assume.
5. Check for existing formulas.
6. Note template-specific conventions, such as sign conventions, subtotal structures and separate tabs.